# Code review: reading a workflow run thread's events

This Python code targets Claude Managed Agents (beta, header `managed-agents-2026-04-01`). It runs when `session.thread_created` announces a thread of a workflow run, which is the server's execution of a program written by the primary thread's agent.

```python
history = list(client.beta.sessions.threads.events.list(thread.id, session_id=session.id))
prompt = history[0]
```

**Comment 1: the list may be empty.** The server writes a run thread's first event after `session.thread_created`, so `history[0]` can fail. Opening a stream afterward does not repair this, because a thread's stream does not replay earlier events, and anything written between the two calls would be missed. Stream first, list second, and deduplicate by `id`:

```python
with client.beta.sessions.threads.events.stream(
    thread.id,
    session_id=session.id,
) as stream:
    seen = set()
    for event in client.beta.sessions.threads.events.list(
        thread.id,
        session_id=session.id,
    ):
        seen.add(event.id)
        print(f"[{event.type}] {event.processed_at}")
    for event in stream:
        if event.id in seen:
            continue
        print(f"[{event.type}]")
```

The list call returns all past events of the thread, with fields such as `type` and `processed_at`.

**Comment 2: find the prompt by type, and leave its text alone.** The prompt is the thread's first `agent.thread_message_received` event. Expect the primary thread's ID in `from_session_thread_id` and no `from_agent_name`. Extracting values from the wording is unsafe, as the API does not guarantee that text.

**Comment 3: completion is signaled elsewhere.** To learn that the thread is done, watch the primary thread's stream, `/v1/sessions/{session_id}/events/stream`, for the thread's `session.thread_status_terminated` event. Do not search the history for what the thread returned to the workflow; no event records it.